To find the skills and plugins that Claude uses anywhere in Slack, an admin of a Team or Enterprise organization goes to the admin settings for Claude Tag, the product that lets a team mention Claude in its Slack channels. After launch, open `claude.ai/admin-settings/claude-tag`, look below the organization-wide settings for **Claude's access**, and choose the **Skills and plugins** tab among the five shown there.